An administrator who has deployed a remote MCP server to Claude Desktop on 3P may need to find it in the app before it has ever connected, for example while it still waits for a sign-in. Such a managed server has two places worth checking. The fallback is **Plugins > Your plugins > Show all**, but the first place to look is the **Plugins** page under **From your organization**.